Two phrases in a Claude Cowork pipeline review prompt shape the output. "Say why in one line each" sets a length limit per item, which keeps the section on at-risk deals scannable so meeting time goes to the deals that need it. "Manager-ready review doc" asks for the write-up alongside the data, telling Cowork to write the narrative around the scores.